**Q: If a client asks for a protocol version my remote MCP server doesn't support, I believe I should answer with a 400. Have I got that right?**

You have. The deployment checklist in the `build-mcp-server` skill, which ships in Anthropic's `mcp-server-dev` plugin, says a remote streamable-HTTP MCP server should honor the `MCP-Protocol-Version` header and return HTTP 400 for unsupported versions. In the checklist's words: "`MCP-Protocol-Version` header honored (return 400 for unsupported versions)". It sits next to another header check, validation of the `Origin` header on `/mcp`, which the checklist describes as a spec MUST for DNS rebinding prevention.